**Q: Is there a Homebrew formula for the Claude CLI, or just an install script?**

Both exist. The tool is the `ant` CLI, which you use to sign in to the Claude API on your own computer. On macOS, Homebrew installs it from Anthropic's tap:

```bash
brew install anthropics/tap/ant
```

The install script runs through curl and works on macOS, Linux, and Windows Subsystem for Linux (WSL):

```bash
curl -fsSL https://platform.claude.com/install/ant.sh | sh
```

A Mac user can choose either command. The Homebrew route is listed for macOS, so on Linux or inside WSL, use the curl command. Once the CLI is installed, `ant auth login` signs you in.